Olu administers cloud access for a team that uses Claude Platform on AWS. A developer asks him how to inspect their agent's note container using the AWS credentials they already hold.

On Claude Platform on AWS, the beta Retrieve a Memory Store request is signed with AWS SigV4 and names the workspace in a header. A memory store is a named, workspace-scoped container for agent memories. Olu shares this command:

```bash
curl https://aws-external-anthropic.$AWS_REGION.api.aws/v1/memory_stores/$MEMORY_STORE_ID \
    -H 'anthropic-version: 2026-10-21' \
    -H 'anthropic-beta: agent-memory-2026-07-22' \
    --aws-sigv4 "aws:amz:$AWS_REGION:aws-external-anthropic" \
    --user "$AWS_ACCESS_KEY_ID:$AWS_SECRET_ACCESS_KEY" \
    -H "x-amz-security-token: $AWS_SESSION_TOKEN" \
    -H "anthropic-workspace-id: $ANTHROPIC_AWS_WORKSPACE_ID"
```

The region appears twice, in the hostname and in the `--aws-sigv4` string. The access key and secret go to `--user`, the session token goes in `x-amz-security-token`, and `anthropic-workspace-id` carries the workspace ID.